Cowork and Microsoft 365 are assigned the adjacent document and regulatory use cases in Anthropic's Claude Science product guide, with qualified human review before anything enters a regulated record. The list covers protocol and synopsis drafting against the sponsor shell; CSR (clinical study report) section drafting from TLFs (tables, listings and figures); CTD (Common Technical Document) module authoring and gap analysis against current guidance; SAE (serious adverse event) narrative drafting and QC (quality control); medical information response drafting; and SOP (standard operating procedure) drafting, deviation write-ups and inspection-readiness summaries.